Typing `/hepl`, pressing `Enter`, and getting `/help` anyway is how older Claude Code versions worked. As long as the command menu listed a close match for the typed name, that match ran and no `Unknown command` message appeared. Current interactive terminal sessions report the unmatched name and suggest the closest command without running it. The automatic running of a near match applied before v2.1.236.